Solve Intelligence, which builds AI for patent work with Claude, is used by more than 700 law firms and in-house teams, according to Anthropic's case study of the company. That user base includes thousands of patent attorneys. Within the product, Claude handles much of the reading, searching, reasoning and drafting, and the attorney makes every call, which leaves attorneys free to focus on judgment and clients.